Two days before a nonprofit's Zoom webinar, volunteer manager Andre has a spreadsheet of sign-ups to load, one cancellation to remove and a guest speaker to swap. He asks the charity's developer whether attendees and speakers need separate permissions.

One pair of scopes handles both groups. The classic OAuth scopes reference in the partner-built Zoom plugin, found in Anthropic's knowledge-work-plugins repository, lists registrant and panelist changes under `webinar:write` and `webinar:write:admin`. A scope is a named permission that the app is granted.

For registrants, the APIs are Add a webinar registrant, Delete a webinar registrant, Update registrant's status, Perform batch registration and Update registration questions. For panelists, they are Add panelists, Remove a panelist and Remove all panelists. Andre's tasks match Perform batch registration, Delete a webinar registrant, Remove a panelist and Add panelists. The admin scope is described as covering "all user Webinars".